**OK to key my config on the role's name?**

Hi all! Our script lists roles through the Claude API and matches on names like "Project Editor" because they're easy to read. Any downside?

**Answer:** Yes, that match can break. In the RBAC Roles API (beta organization API, Claude Enterprise organizations only), `display_name` is the role's name. For a built-in role, meaning one that Anthropic provisions, it is Anthropic's name for the access the role grants, and Anthropic may change it. For a lasting reference, store the role's `id`, which looks like `rbac_role_016J8xVtKpDq3Wy9ZmN2hR4s`. Your script can read both fields from `GET /v1/organizations/rbac_roles`, match on `id`, and show `display_name` to people.